**What do people typically use the TinyFish plugin for Claude for?**

The TinyFish listing in the Claude marketplace names a range of common uses. Several are scraping jobs: web scraping and data extraction behind logins and navigation; scraping tables, app reviews, and local businesses for lead generation; and scraping public social media profiles and posts. Others involve lookup and capture, such as website screenshots, public records search, and trademark search. The listing also mentions downloading invoices, receipts, and billing statements from a customer portal, doing research across many sources, and pulling live data from web apps.